After a reorganization at a publishing house, the "Digital" department is now called "Audience," and the operations manager wants the matching group in Claude Enterprise to carry the new label. In the Claude platform's organization API, Update RBAC Group changes an RBAC Group's name:

```
POST /v1/organizations/rbac_groups/{rbac_group_id}
```

The method is `POST`, and the group's ID goes in the path. Whether the call can be used depends on where the group came from. A group provisioned by an identity provider has the source type `"scim"`, and such groups cannot be modified via the API. The manager should therefore check the department group's origin first: if the company's identity provider provisioned it, this endpoint cannot rename it.